**Q: I want to check who my MCP server token was issued to using `mcpdo`. Will `auth/show` dump the raw bearer token into my terminal?**

It won't. In the MCP Inspector's `mcpdo` tool, `mcpdo auth/show <url>` prints the decoded access-token claims for the server at that URL and never prints the token itself. Claims are the fields carried inside the token.

```bash
mcpdo auth/show https://api.example/mcp
```

If you need to see the access token, look in the MCP Inspector web client's Connection Info panel or the TUI's **Auth** tab (key `a`), which both show it along with the authorization status, client registration type, client ID and granted scopes.